**Q: My Claude Cowork session lists something called "Folder instructions". What is that, and can I write rules that apply to only one folder?**

**Folder instructions** is how a Cowork session lists a file named `CLAUDE.md` when Claude reads or changes it. That file is the way to give instructions for one folder. Add `CLAUDE.md` to a folder you've selected in a session, and describe how you want Claude to work there. You can create and edit it yourself or ask Claude to do so. For example:

```markdown
Name new files with the date first.
Keep each summary to one page.
```

Working in a folder on your computer requires Claude Desktop. Instructions meant for all Cowork sessions go in Global instructions under **Settings > Cowork**.